**Links vanish in a very long reply**

Lucas, an engineering manager, asks Claude Code for one giant audit of his team's backlog. Earlier in the session every `owner/repo#123` mention was clickable. In this report, which runs to around 1,500 lines, none of them is.

The size of the reply is responsible. Claude Code does not create issue reference links in a reply longer than about 1,000 lines or 100,000 characters. Passing either limit leaves all references in that reply as plain text, however correctly they are written. Both figures are approximate.

Lucas can ask for the audit in several shorter replies, for example one per component, so that each stays under both limits. Two-part references outside code formatting then link again, given that his terminal supports hyperlinks and his repository is on github.com.